Background subagents in Claude Code changed how they handle permissions in version 2.1.186 (June 22, 2026). They began surfacing their permission prompts in the main session, where previously such requests were denied automatically. The dialog shows which agent is asking, and pressing Esc denies just the tool in question.